A research librarian at a publishing house has built up months of projects and uploaded files in the company's Claude Enterprise workspace. She hears that the company has just begun encrypting Claude data with a key from its own cloud account, and she assumes her older projects now fall under that key.

They don't. With customer-managed encryption keys (CMEK) for Claude Enterprise, only content stored after the organization's Owner or Primary Owner connects a key is encrypted with that key. The moment of connection is the dividing line, because CMEK applies to certain new Claude data at rest, such as chats, projects, and files. To tell whether a given project or file could be covered, she should find out when the key was connected and compare that with when the content was stored.